**Q: My understanding is that Anthropic's earnings-analysis skill treats an earnings update as a quick job for readers who already know the stock. Is that right?**

Yes. The `earnings-analysis` skill in `anthropics/financial-services` defines the earnings update as a fast-turnaround format, to be published within 24-48 hours of the earnings release, or 1-2 days. Its audience is clients already familiar with the company. The report concentrates on what is new: whether results beat or missed estimates, key metrics, updated estimates, and the impact on the investment thesis. The skill's speed and timeliness requirement tells Claude to focus on new information only and not to rehash company background extensively.